**Decision guide: matching a need to the Box connector for Claude**

The Box connector in the Claude marketplace brings enterprise content from Box into Claude. Which part of it matters depends on the job.

**If the goal is an answer from documents,** the connector has three AI question-answering tools whose names mark their scope. `ai_qa_single_file` refers to one file, `ai_qa_multi_file` to several, and `ai_qa_hub` to a Box hub.

**If the goal is pulling information out,** two extraction tools are listed, `ai_extract_freeform` and `ai_extract_structured`.

**If the work follows a familiar pattern,** skills can guide it. General-purpose and industry-specific skills cover common Box tasks and workflows in financial services, life sciences and legal.

**If a file needs changes,** the user can preview the content beside the conversation and request revisions from Claude.

**If the output should end up in Box,** both new files and updated ones can be saved there directly. Claude Docs are explicitly included.

**If a binary file has to be uploaded or downloaded,** an administrator comes first. Those transfers require the relevant Box MCP Server tools to be enabled by an administrator.

**If an expected tool is missing,** its availability is an administrative matter, since administrators manage which tools are available.

**If the question is what Claude may reach,** the organization's existing Box permissions and governance controls apply to the connector's use of Box content.